The deployment run history of a Claude Managed Agents (beta) scheduled deployment, normally one record per trigger attempt, gets no entry in one kind of shutdown. The deployment becomes archived, which is terminal, and it creates no further sessions. The cause is its agent. If the deployment was archived in the very operation that affected the agent, the agent was archived. If the change came only at the next scheduled trigger, which found the agent missing, the agent had been deleted.